**Quick sanity check before I estimate costs: for a Claude API call with function calling, I only pay for the user's message and Claude's reply, right?**

That estimate would come out too low. The input side of the bill covers every token sent to the model, and that includes the `tools` parameter, the part of the request where you list the tools that Claude may call. The output side covers all the tokens that the model generates.

A third item appears when the request uses server-side tools, meaning tools that Anthropic runs on its own infrastructure. These can carry usage-based pricing in addition to tokens, such as the per-search charge for web search. An estimate therefore needs total input tokens, total output tokens and any server-side tool usage.